**Must I squeeze whole numbers into `number`, or does `integer` exist?**

*Beginner here, building a schema so Claude returns inventory counts as JSON. I'd like a fallback value on the field too.*

Use `integer`. Claude's structured outputs, the feature that makes output follow a JSON schema, support seven basic JSON Schema types: object, array, string, integer, number, boolean and null. The `default` property is allowed on any supported type, so your count field can be written this way:

```json
{ "type": "integer", "default": 0 }
```

The same types and `default` are available in JSON outputs and in strict tool use, which means tools with `strict: true`. On Claude 5.5 and earlier models, some rules and limits differ.